Customers of a moving company watch a quote assistant check truck availability, distances and crew schedules, one tool call after another. The product manager wants a short status line for each stage and has no room on the phone screen for an account of the model's reasoning.

On Claude Sonnet 5.6, the thinking `display` value `"updates"` matches this layout. The model writes progress updates between tool calls, and `"updates"` returns just a summary of each one, leaving out the reasoning summaries that `"summarized"` would add. Without a `display` value, a `thinking` block carries no text at all.

The Messages API request must include the `thinking-display-updates-2026-08-18` beta header for this value:

```json
{
  "model": "claude-sonnet-5-6",
  "max_tokens": 16000,
  "thinking": { "type": "adaptive", "display": "updates" },
  "messages": [{ "role": "user", "content": "..." }]
}
```